A freelancer has just finished his contract on a wedding-planning app, and the remaining developer prefers to start over with a new token for the link between Claude and the vendor-search MCP server. Uninstalling everything feels excessive.

For MCP tunnels on Claude Platform (research preview, access by request) deployed with the Anthropic Helm chart through programmatic access, rotating the tunnel token is a change to one value. In `values.yaml`, `tunnel.tokenVersion` is a quoted string such as `"1"`, and the developer increments it:

```yaml
tunnel:
  tokenVersion: "2"
```

Saving the file doesn't rotate anything yet; the rotation takes place on the next upgrade of the release. When the setup component re-runs for it, it reuses the tunnel ID stored in the `mcp-tunnel` Secret and never creates a second tunnel.